Each city that licenses a pothole-reporting app picks its own fields, so the Go backend assembles a description of the wanted JSON at runtime as a map. So far the developer has pasted that map into the prompt and hoped Claude would comply.

Structured outputs on the Claude API replace the hoping: the response follows the JSON schema sent with the request. In the Claude Go SDK, the map travels through three nested parameters:

```go
params := anthropic.MessageNewParams{
	Model:     anthropic.ModelClaudeOpus5_6,
	MaxTokens: 1024,
	Messages: []anthropic.MessageParam{
		anthropic.NewUserMessage(anthropic.NewTextBlock(report)),
	},
	OutputConfig: anthropic.OutputConfigParam{
		Format: anthropic.JSONOutputFormatParam{
			Schema: citySchema, // map[string]any
		},
	},
}
```

`Schema` holds a `map[string]any`, `JSONOutputFormatParam` fills `Format`, and `OutputConfigParam` fills `OutputConfig`. Give every object `additionalProperties: false` and drop unsupported features, which cause a 400 error. If the developer wants the SDK to transform the map, the route is `BetaJSONSchemaOutputFormat()`, which belongs to the beta API.